Whether cached prompt content from Claude Code sits on Azure infrastructure or on Anthropic's infrastructure is a question that Microsoft Foundry users answer by checking how their deployment is hosted. The prompt cache stays with whatever serves the model. Azure serves deployments that use the Hosted on Azure option, and Anthropic serves those that use the Hosted on Anthropic option.